A marketing operations lead at a meal-kit company is not a lawyer, and he worries that admitting this during setup will leave him with a stripped-down tool or a warning pasted onto every answer.

The cold-start-interview skill of Anthropic's product-legal plugin (repository anthropics/claude-for-legal) avoids both. When a user picks either non-lawyer role, the skill tells Claude to explain once, and not on every output, that every feature stays usable: launch review, feature risk assessment, marketing-claims review and triage. What changes is the framing. Outputs become research for attorney review rather than verdicts. In place of "cleared to ship," he will get "here's what I found and here are the questions to ask before you ship." The skill's reasoning is that this is "more useful than a green light you can't be sure of."